**Docusign plugin: natural language access to agreements**

The Docusign plugin's listing in the Claude marketplace names three things that users can do through natural language. They can connect with their agreement data, instantly surface insights such as renewal dates and key obligations, and create automated workflows. The listing says that those workflows "keep your business moving faster and with less friction."